**We have a lot of memory stores on Bedrock. Can I pull just the ones made within a certain date range?**

Yes. The Claude API's beta List Memory Stores (Amazon Bedrock) endpoint, `GET /anthropic/v1/memory_stores`, has two optional query parameters for creation time, and both take a date-time string.

- `created_at[gte]` keeps only stores created at or after the time you give. The bound is inclusive.
- `created_at[lte]` keeps only stores created at or before the time you give.

Use one for an open-ended range or both for a window. For example, these parameters select stores created between two moments in March 2026:

```
created_at[gte]=2026-03-01T00:00:00Z
created_at[lte]=2026-03-15T10:00:00Z
```

When you page through results, send these filters again on each request, because the pagination cursor doesn't carry them.